**An agent that can't look things up on the web after a move to self-hosting**

If an agent relied on search or fetch in Anthropic's hosted Managed Agents service, it needs a preparatory step on a self-hosted Claude Managed Agents server: turn on web tools first. Even then, the available set varies from server to server, since it follows the inference provider that the server uses. Review the agent's definition during the move too, because the provider also has a bearing on some of its fields.